Staring at a blank settings file, a developer at an online music school wonders which keys an Amazon EKS install of its lesson-planning agents needs. Piecing them together from scattered snippets has already cost an afternoon.

The release archive of self-hosted Claude Managed Agents has a shortcut. Its folder `kubernetes/chart/examples/` holds a complete values file for each kind of Kubernetes cluster, so the EKS file can serve as the starting point for `cma-values.yaml`.

Read it before adopting it, because one behavior differs from the chart's default. The Amazon EKS example deletes a session's files after 7 idle days, whereas the chart's default for `dispatcher.retentionDays` is `0`, which turns such cleanup off. Teachers who return to a lesson plan after a two-week break could find `/workspace` without their files, so this school should choose a longer period.